While following a guide on the Model Context Protocol (MCP) project, Kwame hit an error he could trigger every time, and he also spotted a confusing paragraph. He mentioned both in chat, where nobody seemed to track them as work to be done.

These belong in GitHub Issues. Under SEP-994 (created 2025-07-17), which defines MCP's communication practices, Issues are the home for actionable items: bug reports with reproducible steps, improvements to the documentation, problems with CI/CD (automated build and deployment pipelines) and infrastructure, and release tasks and milestone tracking. Kwame should file the error with the steps that reproduce it and raise the unclear paragraph as a documentation improvement. A security-sensitive bug would be the exception, because those follow the separate process in the project's `SECURITY.md`.